**Google data controls for a user profile**

*Rust SDK. How do I read and change these? Can't locate the client.*

It sits several levels down in the beta namespace of the Anthropic Rust SDK: `client.beta().user_profiles().providers().google().data_controls()`. The client has two methods, and both use one path:

```
/v1/user_profiles/{user_profile_id}/providers/google/data_controls
```

To read the data controls, call `retrieve(DataControlRetrieveParams)`, which sends a `GET`. To change them, call `update(DataControlUpdateParams)`, which sends a `POST`. Awaiting either call returns a `BetaGoogleManagedDataControls`. The parameter type names use the singular `DataControl`, while the client method and the return type use the plural.